**A teammate created a federation rule and service account in the Claude Console and sent me a pile of IDs. Where do they go in our GitHub Actions workflow?**

Put them in the job's `env` block. Workload Identity Federation (WIF) lets a job trade GitHub's identity token for a short-lived Anthropic access token, and these five variables configure it:

```yaml
env:
  ANTHROPIC_FEDERATION_RULE_ID: fdrl_...
  ANTHROPIC_ORGANIZATION_ID: 00000000-0000-0000-0000-000000000000
  ANTHROPIC_SERVICE_ACCOUNT_ID: svac_...
  ANTHROPIC_WORKSPACE_ID: wrkspc_...
  ANTHROPIC_IDENTITY_TOKEN_FILE: /tmp/gha-jwt
```

The prefixes help you sort the pile: `fdrl_` marks the federation rule, `svac_` the service account and `wrkspc_` the workspace. The organization ID is a UUID. `ANTHROPIC_WORKSPACE_ID` is required when the rule covers multiple workspaces. The last variable is a path, naming the file where the job writes GitHub's OIDC token before it calls the Claude API.